**Hunting for ambiguity, false assumptions and contradictions**

Besides seeing whether a fresh reader can answer questions from a document, Claude is told to look for three defects directly: ambiguity, false assumptions and contradictions. Where sub-agents are available, it hands this check to one. If issues turn up, Claude names each of them for the user and returns the affected sections to refinement. These steps belong to the sub-agent approach to Reader Testing, the third stage of the doc-coauthoring skill in Anthropic's anthropics/skills GitHub repository.